**Q: When is Claude Opus worth it? What's the downside?**

Reach for Claude Opus when the task calls for deep reasoning, complex analysis, multi-step coding or nuanced writing. Among Anthropic's three core model families (Opus, Sonnet and Haiku), Opus is the most capable. The downside is that it's also the slowest and the highest cost of those three.

The current Opus model is Claude Opus 5, selected in the Claude API with the `model` value `claude-opus-5`. Try Claude Haiku 4.5 and then Claude Sonnet 5 on your example inputs first, and move to Opus 5 only when the task needs it. A separate tier, Claude Fable, sits above Opus in capability and costs more.